A "rock garden" on a mountain bike trail is the image used to explain how researchers can see a setback: as a chance to build skill and make the project better, and not as something that merely blocks the way. This comparison underlies the term "adversity feature" and the core principle "Capitalize on the 'adversity feature'". Both come from Adversity Response Planning, Skill 6 of the scientific-problem-selection references in Anthropic's Bio-Research plugin.